Adding a separate second Claude Enterprise organization later costs less than pulling apart a single organization that was consolidated too much. An organization is the boundary around members, groups, settings, and data, and nothing crosses it. Pulling one apart is therefore a full rebuild that includes domain verification across both organizations and re-provisioning the members who move.